Claude Models on Google Cloud (Anthropic managed) falls outside the Google Cloud setup for Workload Identity Federation (WIF). That setup registers Google's issuer with Anthropic, binds a Google service account to an Anthropic service account, and exchanges identity tokens for short-lived Claude API access tokens. None of those steps is needed for this offering, whose users authenticate with Google Cloud credentials instead.